`output-300k-2026-03-24` is a beta header for the Message Batches API that lifts maximum output to 300k tokens. It works with Claude Opus 5.5, Opus 5, Opus 4.8, Opus 4.7, Opus 4.6, Sonnet 5.5, Sonnet 5, Sonnet 4.6 and Haiku 5.5. Among the four latest models, Claude Haiku 5.5 alone appears in that group. Claude Fable 5.2, Claude Opus 5.6 and Claude Sonnet 5.6 are not among the supported models.